Numbers in a used-camera pricing tool's weekly report come out too high. The developer takes each session's total token count and then adds the tokens spent on second opinions from a stronger model, believing that those are tracked apart.

She is counting them twice. In Claude Managed Agents (beta), tokens from a consultation with the advisor, the model that the primary thread asks for guidance, appear in the advisor thread's usage and are already included in the session's usage totals. The thread figure serves as a breakdown, and the session figure is the complete number.

Consultations also count against a session budget, at the advisor model's list price. A budget amount is given in cents, so `"500"` means $5, and advice from a `claude-opus-5-6` advisor draws on that same $5 at that model's list price. Advisor models are unavailable on Amazon Bedrock.